Measuring a deployed Claude ticket classifier calls for two modifications to the script. First, make it compare the intent that Claude predicted against the true intent from the test case. Second, have it return the token usage of the API call, so cost can be derived from the input and output tokens consumed. Anthropic's Python example does this with an added `actual_intent` parameter and with `message.usage`.

```python
usage = message.usage
...
correct = actual_intent.strip() == intent.strip()
return summary, intent, correct, usage
```